**Telling your own memory stores apart in a Bedrock listing**

Whether the requester is the creator of a given Claude memory store can be read directly from the list results on Amazon Bedrock. Each item carries a flag that is true for a store made by the caller of that list request and false in every other case. In the response of the beta List Memory Stores (Amazon Bedrock) endpoint, `GET /anthropic/v1/memory_stores`, the flag is the `created_by_me` field.